# Worked example: routing an MCP tunnel to your own server

Suppose a developer uses `/create-docker-mcp-tunnel` (mcp-tunnels plugin) to expose an existing MCP server, running as a process on the host, through an Anthropic MCP tunnel under the subdomain `wiki`. The mcp-proxy container reads a `routes` setting that maps each subdomain to an upstream, the server that receives the traffic.

**First attempt.** The developer writes `routes` as a YAML list of objects, and the proxy exits with `cannot unmarshal !!seq into map[string]string`. The setting has to be a map, in the form `routes: { name: http://host:port }`.

**Second attempt.** With the shape corrected, the route points at `127.0.0.1`. The result is `IP validation failed: <ip> is not a private address`, because that address, like a public IP, falls outside the RFC1918 private ranges. One option is a deliberately narrow `upstream.allowed_ips`, and the command advises avoiding `0.0.0.0/0` except in local testing. The other is to run the upstream as a Compose service on the proxy's network.

**Third attempt.** The developer tries `host.docker.internal` under rootless Docker and gets `dial tcp ...: connect: connection refused`. Rootless Docker is unable to reach the host network namespace, so the server needs to become a Compose service rather than a host process.

**Resolution.** The server is added to `docker-compose.yaml` as a service sharing the proxy's network, and the route names that service. The command's sample server shows the pattern:

```yaml
routes:
  echo: http://hello-mcp:9000
```

Here `hello-mcp` is the Compose service and `echo` is its subdomain.